**If I type `/bg` in Claude Code while Claude is halfway through an answer, do I lose that answer? Also, I'm on a Mac and I'm wondering whether upgrading will wipe the permissions I gave background agents.**

You keep both, as of Claude Code 2.1.153. In that release, running `/bg` while Claude is responding began continuing the response in the background session, where previously the response was dropped.

On macOS, 2.1.153 made background agents show up under the name "Claude Code" in Privacy & Security. The release also made them keep their permission grants across upgrades.